**Creation capabilities in Claude Enterprise custom roles**

On Enterprise plans, a custom role is a set of permissions that decides which Claude features a member can use. It applies only to members whose role is set to "Custom." Several of its capabilities govern what a member can make, and for some of them a member who lacks the capability can still open work that others share.

The Artifacts capability lets a member create and publish artifacts from Claude Code and Cowork and share them within the organization. A member without it can open artifacts shared with them, comment on them, and change their data, up to Contributor access. Creating, editing, publishing, and sharing artifacts are all unavailable to that member.

Docs grants the ability to create docs with Claude Docs, and Slides grants the ability to build slide decks with Claude Slides. Members who have neither can still open the docs and decks shared with them.

Claude Design is governed by two capabilities. Design, listed under Artifacts, covers creating designs in conversations and in the Artifacts tab. Members without it can still open, comment on, and use designs shared with them. Claude Design [standalone] covers the standalone product at claude.ai/design, and it has no control over Claude Design in conversations or the Artifacts tab.

Two more capabilities complete the group. Design systems is the ability to create and edit design systems. Motion is the ability to make short motion pieces that play in place and export as video.